An earlier Opus version can advise a later one in the beta advisor tool of the Claude Messages API. This request fragment is a valid pair, with Claude Opus 5.6 executing the task and Claude Opus 5 advising:

```json
{
  "model": "claude-opus-5-6",
  "tools": [
    {
      "type": "advisor_20260301",
      "name": "advisor",
      "model": "claude-opus-5"
    }
  ]
}
```

All listed executors accept that advisor except the 5.1 and 5.2 versions of Claude Fable and Claude Mythos. Four more advisors are supported by the same executors: Claude Opus 5.5, Claude Opus 5.6, Claude Fable 5 and Claude Mythos 5.